**Exercises: predict the result of a Claude Tag repository update**

Each exercise sends a JSON body to Update Bundle Repositories in the Claude Tag API (beta, Claude Enterprise organizations only). `repositories` is the Bundle's write access list, and `read_only_repositories` is its read-only list.

**1.** The write access list holds `acme/api` and `acme/web`, and a colleague added `acme/web` in claude.ai. You send `{"repositories": ["ACME/api", "acme/api"]}`.

*Answer:* `acme/web` is removed. A sent list replaces the stored one, whoever added its entries, and order, letter case, and repeats are ignored. The read-only list wasn't sent, so it is untouched. To keep `acme/web`, read the current list first and merge.

**2.** You send `{"repositories": ["acme/*", "acme/api"]}`.

*Answer:* Refused. `owner/*` can't share the write access list with a repository of the same owner.

**3.** `acme/docs` is read-only. You send only `repositories`, now including `acme/docs`.

*Answer:* Refused, because an added entry can't cover a repository held in the unsent list. Send both lists, with `acme/docs` only in the write access list. A read-only list can't name what the same request's write access list covers.

**4.** You send `{"read_only_repositories": []}`.

*Answer:* The read-only list is cleared. `null` clears it too, but prefer your client's empty list. Access that survives a removal, or that reads never list, remains.

**5.** The Bundle's `acme/api` was renamed `acme/api-v1`, and another repository took `acme/api`. You want only the newcomer, and you send `{"repositories": ["acme/api"]}`.

*Answer:* `repository_renamed`, mapping `acme/api` to `acme/api-v1`. Sending `["acme/api-v1"]` would change nothing. Send `["acme/api", "acme/api-v1"]`, which grants both, and then `["acme/api"]`.